**MCP Server Cards**

MCP Server Cards are publicly accessible, read-only metadata documents, served over HTTP, that describe a remote Model Context Protocol (MCP) server before any connection is opened. A card tells a client that the server exists, where to connect, and which transports and protocol versions it supports. The Server Card extension was chartered by SEP-2127, an Extensions Track proposal created on 2026-01-21. SEP-2127 has reached Final status and is kept as a historical record of the accepted design, so later protocol changes appear in the current specification rather than in the proposal.